Windsor.ai for CRM & Pipeline is a Claude marketplace plugin that works with twelve named services. The ad platforms are Meta Ads, Google Ads, TikTok Ads, LinkedIn Ads and Microsoft Ads. For analytics it works with GA4 (Google Analytics 4). The CRM (customer relationship management) systems are GoHighLevel, HubSpot, Salesforce, Pipedrive, Zoho CRM and ActiveCampaign.